**Q: My understanding is that the Enterprise Admin Console layers on top of our Claude Desktop MDM profile, so I only need to enter the settings I want to change. Right?**

No. In a migration, the console's configuration takes the place of the managed profile's, so you need to set every setting your organization relies on in the console itself.

Start by importing your current configuration file into the Enterprise Admin Console. If some settings vary from one group of users to another, put those in permission policies. Then compare the result with what your profile enforced and fill in anything that's missing.